A market researcher likes watching the analyst's tool calls scroll past while it works, and asks the developer on her team which part of the server delivers those updates to whoever is watching.

The developer points to `src/activity.ts` in the Chat SDK × Claude Managed Agents quickstart (`managed-agents/chat-sdk` in anthropics/claude-quickstarts). That file does in-process fan-out of turn activity to live subscribers. Fan-out means one stream of activity is passed along to multiple listeners, and in-process means this happens inside the running server process.

Neighbouring pieces are easy to locate. The API core in `src/app.ts` includes an `/api/activity` route, and the activity feed that shows tool calls is part of the chat page in `web/`. After a turn, its tool calls remain in the transcript as a collapsible trace, whose format is defined in `src/brief.ts`.